If the general branch of a Claude API error handler in TypeScript comes first, the specific branches after it never run. The cause is inheritance: each typed error in `@anthropic-ai/sdk` derives from one parent, so a test for that parent matches them all. Put narrow tests ahead of the broad one. The shared parent is `Anthropic.APIError`, which is also where the typed `status` field comes from.

```typescript
if (error instanceof Anthropic.AuthenticationError) {
  console.error("Invalid API key");      // narrow test first
} else if (error instanceof Anthropic.APIError) {
  console.error(error.status);           // broad test last
}
```